**Tracing a DHS figure to its survey, country, and year**

Survey, country, and year are the three details that identify where a Demographic and Health Surveys (DHS) Program figure came from. In a program that its Claude marketplace listing describes as spanning more than 90 countries and 450+ household surveys, those details tie a number to one specific survey. The same listing states that an appropriate citation with all three accompanies all results from the Demographic and Health Surveys MCP, the Model Context Protocol integration that connects AI tools to the program's public aggregate-indicator API.